While preparing training slides, technical writer Noor clicks a link in the Model Context Protocol (MCP) docs and reaches a dead page. She has never contributed and assumes that fixing it means cloning code and learning the build. For a small fix such as a typo, a broken link or a small specification bug, one step is enough for someone outside the `modelcontextprotocol` GitHub organization. Noor opens an issue in the specification repository with the "Report a bug" form, at github.com/modelcontextprotocol/modelcontextprotocol/issues/new?template=bug_report.yml, and describes the fix. If she wanted something other than a small fix, such as reworking how a guide explains a topic, she would raise it in the relevant working group's Discord channel or in `#general`. A member or maintainer can pick it up from there.